An operations director notices staff eager to try AI tools and considers postponing any decision until next year. Meir Amiel, Salesforce's President and Chief Trust and Infrastructure Officer, explained why he treats safeguards as a priority now in an interview Anthropic published on December 18, 2026.

His argument starts from demand. Everyone sees AI's generational potential and the value it can create for their organizations, Amiel said, so they will find ways to use it. "If we don't give customers a trusted path, they'll find their own," he said, and that is where mistakes can introduce real security, privacy, and compliance risks. He concluded that trust has to be built in at the foundational layer, not added after the fact. In practice, he said, organizations need a secure, governed way to use AI from the start, so they can capture the upside without introducing unnecessary risk.